**Getting a first cloud environment through Claude Code onboarding**

New users of Claude Code cloud sessions need an environment for those sessions to run in, and onboarding supplies one unless their organization has turned off personal environments. Pro, Max, and Ultra subscribers who onboard on the web receive it automatically. Those who go through the CLI have Claude Code attempt the creation, such as once `/web-setup` has sent their token. Either way, the resulting environment is named **Default**.